Having bash installed somewhere on `PATH` is not enough for a host that runs a self-hosted Claude Managed Agents worker through the SDK helpers. A shell at `/usr/local/bin/bash` alone does not satisfy the requirement, since the helpers use one fixed location: `/bin/bash`. Language choice adds to the checklist. TypeScript workers also depend on Node.js 22+ and find `unzip` and `tar` through `PATH`, while Python and Go workers handle archive extraction with standard library code.